# Moving a sandboxed Agent SDK app from a Mac to a Linux host

An application written with the TypeScript Agent SDK passes the same `sandbox` option to `query()` on every machine, but some sandbox behavior is tied to the platform. Check these points before deploying.

| Item | macOS | Linux |
| :- | :- | :- |
| Prerequisites | Platform support | Platform support, plus tools like `bubblewrap` and `socat` |
| `network.allowLocalBinding` (default `false`) | Lets processes such as dev servers listen on ports and connect to localhost | Defined for macOS |
| `network.allowAllUnixSockets` (default `false`) | Access to all Unix sockets | Access to all Unix sockets and to VM sockets (`AF_VSOCK`) |

The third row means that a `true` copied from a laptop configuration grants an extra class of sockets on the Linux host.

Other fields hold values that may change with the environment. `ripgrep` configures a custom ripgrep binary for sandbox environments with a required `command` string and optional `args`. `filesystem`, a `SandboxFilesystemConfig`, contains the read and write restrictions. `network`, a `SandboxNetworkConfig`, includes `httpProxyPort` and `socksProxyPort`, the numeric HTTP and SOCKS proxy ports for network requests. The three objects and both ports are `undefined` until you supply them.

A Linux configuration with illustrative paths and ports:

```typescript
sandbox: {
  enabled: true,
  ripgrep: { command: "/usr/bin/rg" },
  filesystem: { allowWrite: ["/srv/app/build"] },
  network: {
    httpProxyPort: 8080,
    socksProxyPort: 1080
  }
}
```